Claude's GitHub integration, which connects GitHub repositories to Claude chats and projects, requires the user to be authenticated with GitHub. Anyone who is currently unauthenticated gets redirected to GitHub when trying to add a repository. The integration becomes usable only after that authentication step on GitHub is complete, and then repositories, folders and files can be selected.